**One match or some of many: MCP completion payloads**

Suppose a Model Context Protocol (MCP) server on version 2026-07-28 finds exactly one option, `flask`, for a `completion/complete` request. It answers:

```json
{"resultType": "complete", "completion": {"values": ["flask"], "total": 1, "hasMore": false}}
```

If instead ten options exist and the server sends just three, the payload states the larger count and flags the remainder:

```json
{"resultType": "complete", "completion": {"values": ["python", "pytorch", "pyside"], "total": 10, "hasMore": true}}
```

Both payloads use `"resultType": "complete"`, and both are instances of the schema type `CompleteResult`.